**Objection and reply: "We already tested that cell, and it failed"**

In an eval-driven cost-reduction search for a Claude app, a cell is one pairing of model and effort level. After the prompt has been improved on a fixed model, the procedure tests one cheaper cell again, and teams sometimes resist.

*Objection: the cheaper cell failed earlier, so the run is wasted.*
It failed under the old prompt, and that verdict expires when the prompt changes. The cell to retry lies "down-left" of the incumbent: either the same model one effort notch lower, or a model one tier lower at the effort that just passed.

*Objection: cleanup cannot close a large gap.*
In one measured migration, the mid tier's low-effort cell scored 0.64 with the dated prompt and 0.98 after cleanup on the frozen model. That cleanup came in round 3 and was driven by transcripts.

*Objection: then the mechanical audit done before the grid should already have rescued it.*
Nobody has tested that. The 0.98 result belongs to the transcript-driven work and does not demonstrate what the lighter audit achieves alone. An earlier program offers a hint: on one eval, audited cells scored far above cells where only the model had been swapped. That suggests the audit recovers much of the gap, but for this re-probe it is suggestive evidence and not a measurement.

*Objection: this restarts the whole search.*
It costs one cell and has two outcomes. A pass at a cost below the incumbent's sends that cell to the final confirm run. Any other result leaves the incumbent in place, and the model × effort search stays closed.